**I moved working Claude API requests into a batch unchanged. In one environment creation fails with a 400, and in another some items just come back errored. They all set `fallbacks`. Related?**

Yes, both symptoms have one cause: batches don't accept `fallbacks`. How the rejection appears depends on whether a `server-side-fallback` beta is on.

- With the beta, the batch isn't created. You get a 400 error that names the request at fault.
- Without the beta, the request that set `fallbacks` is returned as an errored result.

Strip `fallbacks` from every request before submitting the batch. Refused requests will then come back with `result.type: "succeeded"` and `stop_reason: "refusal"`, and you retry those yourself.